**Q: Why does `cat` on a file outside my project trigger a prompt in Claude Code when I'm using `bypassPermissions`?**

Check whether `permissions.blockReadsOutsideWorkingDirectories` is on. This setting requires Claude Code v2.1.257 or later. While it is on, recognized file-reading Bash commands such as `cat` prompt when they read outside the working directories, even in `bypassPermissions` mode. An unsandboxed retry of a command can prompt too.

The `permissions.blockReadsExemptPaths` key carves out exceptions. On a path that it exempts, some file-reading commands such as `cat` follow your permission rules and permission mode instead.

Auto mode can behave differently: its classifier model may review file-reading commands rather than prompting you, depending on your connection and on server-side review.